**Tracking how many users have imported their history**

For each migration wave from Claude Enterprise to Claude Desktop on 3P (Claude Desktop using a third-party inference provider), admins track how many people have installed the app, signed in, imported, and stayed active in week two. The import figure comes from telemetry, and it should reflect unique users, since repeat imports by the same person each produce a log entry. Set `otlpDesktopLogLevel` to `info` first, or the info-level entry won't be received. The event to look for is `desktop_claude_ai_import`.